**`configs`, `confirm` and `tool_configs`**

These three constructor options are available on the browser and computer toolset classes, in beta in the Claude Python and TypeScript SDKs. `configs` determines which members, the individual tools in the toolset, are enabled. `confirm` takes the callable that approves or refuses each call. `tool_configs`, spelled `toolConfigs` in TypeScript, sets fields for the toolset's entry in the request's `tools` list, such as `cache_control`. The names `configs` and `confirm` are spelled identically in both languages.